Claude Opus 4.8 has a context window, the amount of text the model can work with at once, whose size depends on the platform. According to Anthropic's changelog, the window is 1M tokens by default on the Claude API, Amazon Bedrock and Google Cloud. On Microsoft Foundry, the Claude Opus 4.8 context window is 200K tokens, one fifth of the default size on the other three platforms.